The test runner for a chess-coaching app on the Claude API has effort levels hard-coded for individual messages, chosen while the app ran on one Claude model. Its developer now wants to run the same bundle of speed changes on other candidate models and intends to leave those values alone.

That setting is per-message effort, and it doesn't carry over as written. In a measured latency search, which weighs many speed changes on an eval, each combination (a set of changes switched on together) runs on each configuration (one setting of model, effort and thinking) carried forward. When it does, per-message effort is reset to the levels that the configuration itself accepts. The developer reads each model's accepted effort levels from the effort parameter documentation, then has the runner set per-message effort from those levels for each configuration before the combinations run.